Pricing for Claude Mythos 5.1 is quoted per MTok, meaning per million tokens. Input is $10 / MTok and output is $50 / MTok, so a generated token costs five times as much as a token sent in. Requests made through the Batch API receive a 50% discount that applies to input and output alike, which works out to $5 and $25 per MTok. The model, `claude-mythos-5-1`, is available only to organizations verified through Anthropic's verification programs.